**Creating a project from the working folder in Claude Cowork**

A project created from the working folder keeps an "Ask the Company" agent's service catalog and ground rules attached as the agent evolves. The working folder is the single folder of reference files, such as the service catalog export, team directory and glossary, that you give Claude access to in the Claude desktop app. After setting up that folder for Claude Cowork, create the project from it.